**Claude Code runs in its own terminal on my machine, well away from my self-hosted Claude Managed Agents work. So it can't touch the token from my server login, can it?**

It can, depending on which profile is your default. `cma-server-admin login` writes an `ant` CLI profile named `cma-server`. If that profile is the default, Claude Code can send your token to the Claude API.

Separate terminals address a different hazard, namely that Claude Code reads `ANTHROPIC_BASE_URL`, the variable you export to point `ant` at your server. You need both precautions. Make sure that some other profile is the default, and pass `--profile cma-server` on the `ant` commands that should use your server login. Worker commands (`ant beta:worker`) ignore that flag and reach the server through the exported variable.